A staff engineer at a game studio keeps pasting the same remark into pull requests by hand, because Claude's automated reviews catch real bugs but say little about a convention her team cares about. She would like the reviewer to take over that chore.

Her studio uses Code Review, the Claude feature on Team and Enterprise plans that reviews GitHub pull requests. What she sees is its default focus: correctness, meaning bugs that would break production.

To change what gets flagged, she adds guidance files to the repository. Code Review is tuned with two of them, `REVIEW.md` and `CLAUDE.md`. One detail matters for `REVIEW.md`: a review follows the version on the base or default branch and never the pull request's own changes, so her new guidance has to land on that branch before reviews follow it.